**Enhanced site navigation**

Enhanced site navigation is the built-in knowledge that Claude in Chrome, Anthropic's browser extension, has about moving around popular platforms. The platforms include Slack, Google Calendar, Gmail, Google Docs, and GitHub. Because Claude already knows how to navigate them, a simple command such as "schedule a meeting" or "update the doc" works without detailed step-by-step instructions from the user.